# Which database answers which question in drug regulatory research

The drug and biologics workflow of the clinical-trial-protocol skill, found in Anthropic's anthropics/healthcare GitHub repository, pairs each regulatory question with a public resource. This workflow, Step 2.2 of the skill's research step, applies only to the intervention types "drug" and "biologics".

Drugs@FDA and the Orange Book are consulted together at the outset. With them Claude classifies the product as a new chemical entity or a previously approved moiety, as OTC or Rx (21 CFR 330-358), as a controlled substance or not (21 CFR 1308, Schedule I-V), and as a small molecule, biologic or biosimilar.

The Orange Book then serves the ANDA track for generics. It identifies the Reference Listed Drug, for which Claude takes the drug name, NDA number, active ingredients and strength, dosage form, route, patent numbers and expirations, therapeutic equivalence (TE) code, and exclusivity expiration, the date when a generic can be approved.

Drugs@FDA supports the 505(b)(2) track for modified products. Similar approvals there yield the indication's approval history, the departures from the reference product that called for new data, precedent bridging study designs, and prior 505(b)(2) approvals of the same modification type.

Combined with ClinicalTrials.gov, Drugs@FDA also feeds the NDA track for new chemical entities. Claude searches by condition and mechanism of action for Phase 1/2/3 designs, safety database size requirements, pivotal trial counts, common endpoints, and studies in pediatric, geriatric, and renally or hepatically impaired populations.

The Purple Book, which covers biologics and biosimilars, and CBER guidance underpin the BLA track. From approved biologics Claude extracts similar products in the therapeutic class, approaches to assessing immunogenicity, manufacturing/CMC complexity considerations and, if a reference product exists, biosimilar development pathways.